**Cleanup that runs however the loop finishes**

Background calls may still be running when an async tool loop on the Claude Messages API quits ahead of schedule. A Python program can prepare by putting its cleanup in a `finally` clause:

```python
try:
    run_loop()
finally:
    end_running_calls()
```

Both functions are the program's own. `run_loop` drives the conversation, while `end_running_calls` stops the remaining work and adds a `failed` result to `messages` for each stopped call. Failed requests can trigger this path, and so can certain stop reasons, the values that say why Claude's response ended. Those include `max_tokens` and `refusal`, among others.